Diego's team builds a host application that connects to dozens of MCP servers, and they have a long internal list of cases where tool labels helped or fell short. He doesn't want to write a specification proposal himself, but he would like the list to influence those who do.

Sharing it with the MCP Tool Annotations Interest Group accomplishes that. The group collects real-world use cases from three kinds of contributors: server authors, client authors and host applications, so that annotation decisions rest on practical needs. From that material it writes problem statements and recommendations addressed to Working Groups or to SEP authors, the people drafting changes to the Model Context Protocol specification. Those recommendations cover annotation design, coherence and prioritization. They are advisory; actual specification changes go through the SEP process.